GitHub Enterprise Server (GHES) works with Claude Tag on one network condition: the instance must be reachable from the public internet. A GHES host that sits on a private network and has no public address can't be connected. Confirm that the instance is publicly reachable before you start creating and registering a GitHub App on it for Claude.